**Q: Surely translating C to Rust without running the compiler leaves a huge pile of errors. Was that the case in the Claude Code Migration Kit's test?**

It wasn't. In Run 3 on 2026-06-11, 7/7 files, totalling 2,513 lines of Rust, were translated compiler-blind. The Step 4 survey build reported 2 errors in round 1 and 0 in round 2, and 11/11 tests passed on the first Step 5/6 run. One condition matters: Run 3 reused the same repository and the rulebook already amended during Run 2. The kit's RUN-NOTES.md credits that amended rulebook for the small round-1 count, noting that Run 2's rule fixes translated clean the second time.